**Is there one Mythos version with adaptive thinking on every platform?**

*We deploy in a few places and I'd love to standardize on a single Claude Mythos model. Possible?*

Not if Claude Platform on AWS is one of those places, because it lists no Mythos model for adaptive thinking (Claude deciding per request whether and how long to think). Support varies like this:

| Platform | Mythos versions |
| --- | --- |
| Claude API | 5.2, 5.1, 5, Preview |
| Claude Models on Google Cloud (Anthropic managed) | 5.2, 5.1, 5 |
| Amazon Bedrock | 5.1, 5 |
| Amazon Bedrock (bedrock-runtime) | 5.2, 5.1 |
| Claude Platform on AWS | none |

Claude Mythos 5.1 is the version common to the first four rows. Claude Mythos Preview appears only in the Claude API row.